**Q: I'd rather not walk through my whole week. I can just tell `/law-student:study-plan` to build the thing, can't I?**

You can. The `study-plan` skill in Anthropic's claude-for-legal Law Student plugin normally runs a life-context check, asking about job, family and other commitments to test whether your weekly hours are sustainable. If you decline (for example, "just build it"), the skill tells Claude to respect that. It also has Claude record the gap as a `confidence_flags` entry with this wording, where the brackets are placeholders:

```
Life-context check declined; plan assumes [N] hours/week is sustainable. Revisit at end of week 2 if adherence is below [X]%.
```

The plan gets built on your stated hours, with that assumption written down.